**Does a denied custom tool call need a reply from the client? (Rust)**

No reply is needed. Claude Managed Agents (beta) answers a denied custom tool call on the server, so a client that sees `Deny` in the `evaluated_permission` of `AgentCustomToolUse` neither runs the tool nor sends a result. A missing or unfamiliar permission also means no execution, but there the Rust loop stops with `anthropic::Error::other`. Returning that error does not close the session.

```rust
// Permission = BetaManagedAgentsAgentEvaluatedPermission
match &call.evaluated_permission {
    Some(Permission::Allow) => { /* run the tool and send its result */ }
    Some(Permission::Ask) => { /* confirm, then wait for the echo */ }
    Some(Permission::Deny) => {} // the server answers it
    other => return Err(anthropic::Error::other(format!("Unexpected permission {other:?}"))),
}
```